**Managed Agents session is already running. Can I add a memory store to it now?**

No. Claude Managed Agents (beta) lets you attach a memory store only at the moment you create the session. A memory store is workspace-scoped persistent memory that survives across sessions, and you attach it by putting an entry of this shape in the session's `resources[]`:

```json
{"type": "memory_store", "memory_store_id": "<your store ID>"}
```

The existence of `client.beta.sessions.resources.add` in the Python and TypeScript SDKs may suggest otherwise, but memory stores are limited to session-create time. If the running session lacks the store, create a new session with that entry included in `resources[]`.